**On the Messages API I control reasoning with the `thinking` object. What carries over to Claude Managed Agents?**

The object itself doesn't. In Claude Managed Agents, thinking is permanently on, the product sets the thinking configuration, and the agent definition has no `thinking` field. That leaves no place to pass a thinking type or a `display` value on the agent.

What you can adjust is effort, set on the agent's model, which changes how readily and how deeply Claude thinks. For visibility, a session emits `agent.thinking`, one of its session events, to report that thinking took place. The event carries no text, so it can tell your app that the agent reasoned but can't show the content of that reasoning.